**Why does looking up one Slack attachment of a Claude Tag Bundle ask for two identifiers? One seems like plenty.**

The record you're looking up is a Bundle target, type `beta_claude_tag_bundle_target`, on `beta/organization/claude_tag/bundles/targets`. Each one represents a single Bundle attached to a single Slack channel or Slack workspace.

A Bundle target doesn't contain the ID of its Bundle, and requests for the target require both the target ID and the Bundle ID. If you track attachments in your own database, store the pair together, since you can't read the Bundle ID off the target afterward. This applies to the Claude Tag API, which is in beta and limited to Claude Enterprise organizations.